An MCP client is the side of the open standard MCP that connects to MCP servers, the components that expose a service's capabilities to AI models. When the servers a developer needs already exist and were built by other developers, the client alone may be all that has to be written. No MCP server needs to be built in that case, which fits the usual real-world pattern of implementing one side and not both.